Having to link a customer all over again is the price of replaying a used refresh token too late in Claude Platform Linked billing (beta). The cutoff falls 30 seconds after the first use. Inside that window one resend is permitted, meant for the case where the answer never reached you; past it, a resend terminates the customer's connection to your app. Since an HTTP library or a proxy could resend without your code deciding to, switch off automatic retries in both places for the refresh request.